# Who hears about a failure: email and webhook channels

Anthropic reports trouble with an organization's own keys and buckets in two ways. Software receives events through organization webhooks, a beta feature of the Claude API. People usually receive email as well.

For a customer-managed encryption key (CMEK), mail about a failure or a recovery goes to members who can manage encryption keys. A failure message names workspaces that the key management service (KMS) turned away recently, though the list might be partial.

For a customer-owned storage bucket, called External Storage in the Admin API, the audience is similar: members whose role lets them manage encryption keys, `admin` being one example. An organization with a bucket and no key still gets this mail. The matching events, `external_storage.failed` (the bucket failed Anthropic's daily check) and `external_storage.recovered` (it passed a check after the failure event was sent), have a further requirement: organization webhooks must be turned on. An organization that has only customer-owned storage requests that access from its Anthropic account team.

The key events have known gaps. Anthropic observes a refusal only when a request uses the key, so an idle key might produce no `external_key.failed`. If about a day passes after the last refusal without a request using the key, Anthropic stops waiting for a success and `external_key.recovered` might not be sent. A KMS outage or timeout doesn't count as a refusal and might produce neither event.

In one case both channels might go quiet together. When keys at several organizations begin failing at roughly the same time, the cause might lie with Anthropic or a cloud provider, and you might miss the two events and the emails.